**Q: Which Claude models take a prefill? Does `claude-sonnet-5-6`?**

A: It doesn't. A prefill, meaning an `assistant` message that you write and place last in `messages`, is accepted by the Claude API only on Claude 4.5 and earlier models. Every other model, Claude Sonnet 5.6 included, returns a 400 error. An older model isn't a guarantee either: if it is retired on the platform you use, all requests to it fail, with or without a prefill. The Model deprecations page shows each model's status. On a model that rejects prefills, end `messages` with a `user` message. Then use structured outputs for JSON that follows a schema, or describe the format in the system prompt. A system prompt instruction doesn't guarantee how the response starts, so check the text in code.